Enabling `opentelemetry-0_33` makes the Anthropic Rust SDK emit one OpenTelemetry span per request. The spans go to the tracer provider that your application registers. This name is a Cargo feature, an optional switch on the beta `anthropic` crate, and the `telemetry` entry in the reference at https://docs.rs/anthropic shows the setup.

```bash
cargo add anthropic --features opentelemetry-0_33
```